For years, a capacity planner has forecast build and test load from headcount. Now the engineers each run coding agents, and her forecasts keep coming in low. Sachin Malhotra describes a related lesson from scaling Anthropic's test impact analysis service, which chooses the tests that run on each change. He wrote that if he were sent back to October 2025, his first difference would be to "account for the AI exponential." He says continuous integration (CI) jobs increase exponentially as two things happen: the average number of agents per engineer rises, and accelerated pull request (PR) approval becomes more sophisticated. At Anthropic, CI jobs grew 25x over six months while only a nominal number of engineers were added. Three quick fixes lasted 70 days, then 29 days, then less than a day.